Dynamic "surge" staffing is a practice that Anthropic's 2026 Agentic Coding Trends Report envisions as one outcome of onboarding times collapsing from weeks to hours. Under it, businesses will be able to surge engineers on demand onto tasks that require deep codebase knowledge. The report says organizations can start staffing projects dynamically, bringing in specialists for specific challenges and shifting resources without the traditional productivity dip.